When members of a Claude Enterprise organization have asked for a directory connector and an administrator wants to grant it programmatically, a single call can both turn the connector on for the organization and approve everyone waiting. That call is a `POST` to `/v1/organizations/connector_requests/{directory_connector_id}/approve` in the Claude Admin API. It is named Approve Connector Request, it acts on one directory connector at a time, and it is in beta.